**A differentiated social studies lesson, from planning to regrouping**

This sequence shows where parts of rules R4 and R5 in the social studies reference of Anthropic's `k12-lesson-differentiation` skill could come into play over one lesson.

**Before class.** The teacher plan already holds per-level misconception notes. Each level's notes list its common disciplinary errors, a teacher prompt, and a signal for pulling a small group. They come from the Learning Commons Knowledge Graph when available and are drafted when not. The plan also assigns tiers in flexible-grouping language, based on this lesson's evidence and not on static ability tracks.

**Opening.** Below-level students may begin with a visual primary source, such as a photograph, map or political cartoon, as a concrete entry point before moving to text-based sources.

**Reading.** Where tiered texts are used, reading complexity differs while the topic, the essential question and the questions remain the same for all tiers. A reduced source set comes with an explicit transfer step: "Analyze this one source first, then apply the same thinking to the second source."

**Analysis.** Below-level students can work with a graphic organizer matched to the thinking type, or with a sentence support for historical or civic analysis: "This source shows ___ because ___. This matters because ___." If the signal named in the misconception notes appears, the teacher pulls a small group.

**Mid-lesson or close.** The formative check gauges readiness through a concrete prompt at either point. A tiered exit ticket counts as one, and the instruction "monitor students" does not.

**After the check.** Tier assignments are written to be explicitly revisable, so the teacher can change them according to what the formative check reveals.